Claude Code usage analytics in the Claude Console (also called the API Console) lets an organization monitor how it uses Claude Code. Three Console roles have access: Admin, Billing and Developer. To reach the analytics, a user with one of these roles logs in to their Claude Console account at platform.claude.com and then goes to the Claude Code page, located at platform.claude.com/claude-code.